To find out if an organization has the Compliance API turned on, send a request to `GET /v1/organizations/compliance_settings`, a beta organization endpoint of the Claude API. Look for the value `"enabled"`, which means it is on, or `"disabled"`, which means it is off. That value sits one level down in the response, under the `type` key of the object named `state`, so code should read `state.type` and compare it against those two strings.